A moving company's app has Claude record every item in a house by calling an inventory function. For large homes, the call sometimes arrives incomplete. The output ran into the Messages API's `max_tokens` limit partway through the `tool_use` block, the content block that carries Claude's tool call. Resend the same `messages` and `tools` with more room. For requests without strict tools, the Python check inspects the final block:

```python
if response.stop_reason == "max_tokens":
    last_block = response.content[-1]
    if last_block.type == "tool_use":
        response = client.messages.create(
            model="claude-opus-5-6",
            max_tokens=4096,
            messages=messages,
            tools=tools,
        )
```

This check is not enough with strict tools, because the response can omit the cut-off call entirely. There, retry with a higher limit after every `max_tokens` stop. Requests with Resumable Messages (beta) enabled follow that feature's handling.